**A session with the Claude Code diff mod, in order**

The diff mod is the plugin built into Claude Code that draws the `/diff` pane of uncommitted changes. A "fetch" is one round of git reads that fills the pane.

1. **Start.** The `session.start` hook binds the engine once and registers `/diff`; if another `/diff` is already listed, the plugin stays idle. It asks `vcs.detect` for the git root and keeps that root through `/clear` and `/resume`. No git runs yet. A resumed session whose turns edited files gets the pane opened as a first edit would open it.
2. **First need.** When `/diff` or the first edit that may open the pane needs the repository, one `git rev-parse` runs at that root. An answer of no repository is remembered too, until `/clear` or `/resume`.
3. **First edit.** The main loop's first landed `Edit`, `Write` or `NotebookEdit` pins the repository and asks to open the pane, provided the terminal has room, checkpointing is on, and this isn't a background session with `tui` set to `default`.
4. **First fetch.** The tree is read before the pane opens, including a `git status` that the built-in panel lacks. It stands in for the change time by which the built-in dates a moved file.
5. **Ongoing work.** Edits that landed refresh an open pane, as do `Bash` and `PowerShell` commands that were not refused, even failed or interrupted ones. Apart from the fetch before an open, these are the only working-tree reads.
6. **Turn end.** `turn.complete`, after a main-loop turn with the pane seen, has the next poll ask a non-git system for its `revision` again.
7. **Next prompt.** If a file was armed with its ask button, `prompt.submit` rechecks it, adds its hunks as context and disarms it. Task notices, scheduled prompts and peers' messages leave it armed.